Calls with customers, prospects or partners are the meetings that belong in the weekly prep briefing, while internal meetings are left out. Claude is instructed to collect every external customer-facing meeting in the chosen date range through the `~~calendar` connector and then apply this filter:

```
Filter out internal meetings — focus on calls with customers, prospects, or partners.
```

These instructions form step 1 of weekly-brief, a command in the Common Room plugin, which is partner-built and kept in Anthropic's knowledge-work-plugins GitHub repository.